**Can I look up details about a file or artifact without pulling down the whole thing?**

Yes. In the Claude Enterprise Compliance API, each kind of item has a metadata-only endpoint next to its content endpoint:

- ID from `files`, or a `project_file` attachment: Get file metadata, paired with Download file content.
- ID from `generated_files`: Get generated-file metadata, paired with Download a Claude-generated file.
- `version_id` from `artifacts`: Get artifact metadata, paired with Download artifact content.
- `project_doc` attachment: Get project document metadata, paired with Get project document content.

Pick the pair by where you found the ID. For downloads and metadata, IDs are opaque strings, so record the originating array or attachment type alongside each ID rather than inspecting how it starts.